A small agency runs a nightly Python job in which Claude refreshes a client's changelog. The owner tracks token use in a spreadsheet afterward and would rather state an allowance for the whole job up front.

The Python Agent SDK offers `TaskBudget`, an API-side task budget measured in tokens. It goes in the `task_budget` field of `ClaudeAgentOptions` and has one integer field, `total`, the total token budget for the task. Because `TaskBudget` is a `TypedDict`, he passes it as a plain dict:

```python
import asyncio
from claude_agent_sdk import query, ClaudeAgentOptions


async def main():
    options = ClaudeAgentOptions(task_budget={"total": 50000})
    async for message in query(prompt="Update the changelog", options=options):
        print(message)


asyncio.run(main())
```

The 50000 here counts tokens, not money.